**The preparation stage of an upgrade**

The preparation stage in an upgrade of self-hosted Claude Managed Agents happens ahead of the maintenance window, the period when the server is unavailable. It consists of extracting the new release and supplying it with a copy of your current settings. The old archive, the old images and the old settings are all retained, because a rollback relies on them. This applies to Kubernetes and Docker Compose deployments alike.